**Q: I got my roadmap from the research-start skill. I figure I should go straight to Westlaw and run the search terms first. Is that the intended order?**

Not quite; running the searches is the third step. The roadmap produced by the research-start skill, in the legal-clinic plugin of Anthropic's claude-for-legal repository, gives students this sequence under "What to do with this":

1. Start with a secondary source to get the framework.
2. Find and read the primary statutes, confirming that the roadmap's citations are current.
3. Run the searches and find the leading cases.
4. Run everything through a citator to verify that it is good law before relying on it.
5. Come back and run `/memo` to scaffold your analysis once you have the rule.